**Not live yet and Delisted (plugin bundles, Claude directory)**

**Not live yet** is the developer portal's status for a plugin bundle that is marked published while nothing is listed in the Claude directory; Anthropic's directory team has to list it. **Delisted** means that the plugin isn't visible in the directory. In that case the developer acts only if they want it listed again, by selecting **Relist plugin** to ask for it back.